**We prototyped on the Claude API and may deploy through Google Cloud or AWS. Will tool approval rules still be available for our agent?**

Yes. Those rules are called permission policies in Claude Managed Agents, and they determine whether a tool call runs, waits for your approval or is denied. The status is identical across three platforms: the Claude API, Claude Platform on AWS, and Claude Models on Google Cloud (Anthropic managed). On each, permission policies are in beta for all models, with the beta header `managed-agents-2026-04-01`.

Note that Claude Platform on AWS and Amazon Bedrock are listed as separate platforms. Bedrock also has permission policies in beta, but it applies its own defaults to toolsets sent without a policy.